**The `install-cli` skill in the Claude Security plugin**

`install-cli` is a skill in the Claude Security plugin for Claude Code, published in the GitHub repository anthropics/claude-plugins-official at `plugins/claude-security/skills/install-cli/SKILL.md`. The skill writes the `claude-security` command to `~/.local/bin`, which lets a user run a scan by name from their shell. Its description reads:

```
description: "Write the claude-security command to ~/.local/bin, to run a scan by name from your shell."
```

The plugin it belongs to puts a team of agents to work as security researchers on a codebase and verifies every finding before reporting it.